**I'm new to the Claude Agent SDK and learn best from working code. What does a full plan mode run look like in Python?**

The Claude Cookbook notebook "The chief of staff agent", published September 12, 2025, uses the pattern below. Plan mode (`permission_mode="plan"`) makes the agent produce a plan without executing it.

```python
from claude_agent_sdk import ClaudeAgentOptions, ClaudeSDKClient

MODEL = "claude-opus-5-5"
PLAN_PROMPT = "Restructure our engineering team for AI focus."  # shortened
messages = []

async with ClaudeSDKClient(
    options=ClaudeAgentOptions(
        model=MODEL,
        permission_mode="plan",
        cwd="chief_of_staff_agent",
        setting_sources=["project"],
    )
) as agent:
    await agent.query(PLAN_PROMPT)
    async for msg in agent.receive_response():
        messages.append(msg)
```

Here `cwd` points to the agent's working directory, `agent.query()` sends the prompt, and the loop over `agent.receive_response()` collects each streamed message so you can pull the plan out afterward. The notebook's real prompt is longer, with company context and output instructions.